Spoken words and typed messages from a Zoom session both reach an `@zoom/rtms` app as buffers that are turned into text with `toString('utf8')`. The person who spoke or wrote is given in `metadata.userName`. In the Zoom plugin's SDK Quickstart for RTMS media, Zoom's real-time speech-to-text arrives through `client.onTranscriptData`, and chat messages arrive through `client.onChatData`, which has the identical signature `(buffer, timestamp, metadata)`.

```javascript
client.onChatData((buffer, timestamp, metadata) => {
  const text = buffer.toString('utf8');
  console.log(`[Chat] ${metadata.userName}: ${text}`);
});
```